For the recommended fix to a problem flagged by risk detection in Claude Managed Agents, expand the finding and look under **What to do**. The same expanded finding holds two more parts. The evidence behind the flag appears under **From the transcript**, where an administrator can check it. The description of the act itself, such as a support triage agent following instructions hidden in a ticket, appears under **What Claude found**.